One command was all that would separate attendees from their first Claude Code routine by the time they left, a Code w/ Claude 2026 session description said. A routine, in that description, has Claude Code read a developer's repo and open a PR before the developer has opened their laptop. The promise was made for the session "Stop babysitting your agents", and the command it pointed to was the following:

```
/schedule
```